Claude Models on Google Cloud (Anthropic managed) is one of three platforms offering self-hosted sandboxes for Claude Managed Agents, alongside the Claude API and Claude Platform on AWS. Availability is beta on all three, under the beta header `managed-agents-2026-04-01`. On the Google Cloud option, you write your own worker, and that worker calls the Environments Work endpoints.